**Which part of a Claude agent workflow can be batched?**

An agent workflow on the Claude API often has two kinds of steps. Some need one request and one answer, like classifying or triaging incoming items up front. Others run as a loop in which the model calls tools over several turns. Only the first kind suits asynchronous batching, because batched requests are single-shot and cannot run a mid-batch tool loop. Send the opening triage pass through the Batch API and keep the tool-using loop out of it.